Which license covers code in the Anthropic SDK for Java depends on timing. A version released before the project moved away from the MIT License stays under MIT terms, and the same holds for any third-party contribution merged before that move. Apart from those two cases, this Java library for the Claude API is licensed under the Apache License, Version 2.0.